Suppose a real-estate agency has used its listings MCP server from Claude for weeks, and an engineer now deploys a second Docker Compose install of that same MCP tunnel in Claude Enterprise. An agent asks Claude to search listings, gets results, and the engineer is tempted to call it done.

A successful answer alone doesn't verify the new deployment. For another install of an existing tunnel, the evidence has to come from that install's own `mcp-proxy` log, the log of the tunnel stack's proxy. From the new install's deployment directory, within 2 minutes of each test call:

```bash
docker compose logs --since 2m mcp-proxy | grep "request completed"
```

If no `request completed` line with `status` `200` or `202` shows up there, the agent asks Claude to use the tool again, and the engineer rechecks. The cycle repeats until this particular install logs one.